**`--api-key-stdin` consumes all of standard input**

`--api-key-stdin` tells the `ant` CLI for the Claude API to read its API key from standard input, which suits a key held in a secret manager:

```bash
op read op://vault/anthropic/api-key | ant --api-key-stdin models list
```

The flag reads everything on standard input, as does `--auth-token-stdin` for an authentication token. A command that uses either one takes its request body from flags. In `ant` 2.0.0 (API version `2026-10-21`), these are replacements for the removed `--api-key` and `--auth-token` flags.